An audiobook marketplace plans a "safety layer": one extra set of permissions marking `acme/royalties` as view-only, stacked over whatever each Slack channel already has. The team expects the stricter setting to prevail.

Claude Tag resolves the conflict the other way. Access comes from Bundles, which attach to Slack channels or workspaces and are managed through the Claude Tag API (in beta, and limited to Claude Enterprise organizations). A session can write to a repository when any one of its Bundles grants write access, even if another grants only read-only access. Bundles that Claude Tag manages, such as a channel's own Bundle, are part of that count.

A read-only Bundle therefore can't cap the others. To stop writes to `acme/royalties`, the team has to find each of the session's Bundles that grants write access to it and remove that grant.